An Activity Feed poller that authenticates with a Console Admin API key can work for a while and then start failing with 401 responses, even though nobody disabled or deleted the key. One explanation is that the key reached its expiration date, something Compliance Access Keys are not created with. The fix is a new key. The Claude Compliance API identifies this case with the type `authentication_error` and the message `API key has expired.`